**Q: So here's my situation: I've got a pile of old recordings to turn into text, and I also want transcripts while meetings are still running. Where do I look in the Zoom plugin for Claude?**

Those are separate guides in the use-case index of the `zoom-general` skill, in the partner-built Zoom plugin of anthropics/knowledge-work-plugins. For the old files, "Scribe Transcription Pipeline" uses AI Services Scribe for on-demand file transcription and batch archive processing.

For live work there are three. "Real-Time Media Streams" consumes live media/transcript streams via RTMS, the short name for that streaming surface. "Transcription Bot (Linux)" runs Linux meeting bots for live transcription workloads. "Meeting Bots" covers building bots for meeting join, capture, and real-time analysis.